After several paid AWS Marketplace invoices, an admin on Claude Platform on AWS might wonder whether the organization has left the Start tier, where new organizations begin. An automatic move is possible, since a growing record of paid invoices can lead to a higher usage tier. Checking the badge on the **Rate limits** page of the Claude Console won't settle the question. Whatever tier a Claude Platform on AWS organization is on, that badge reads **Custom tier**.